A marketing agency shares a Slack channel with one of its clients. Dana, an account manager there, mentions `@Claude` in that channel to get a campaign recap. Claude answers her in the agency's internal channels, but here she gets no answer and no explanation.

The channel is a Slack Connect channel, meaning one shared with another company. By default, Claude Tag (Claude working in Slack through `@Claude` mentions) is off in Slack Connect channels, and it posts no notice there. Complete silence is what the default looks like.

An Owner or a Claude Tag admin can turn Claude on for Slack Connect channels, so Dana should ask one of them. If Claude has already been turned on and still doesn't answer, her admin can check the other known cases. Meanwhile, she can mention Claude in an internal single-workspace channel or a DM.